# Worked example: building the self-hosted Agent Proxy image for Arm nodes

Priya's team runs Claude Code's self-hosted Agent Proxy (public beta) on a Kubernetes node pool of Arm machines. Anthropic's example targets x64, so two values change.

In an empty folder on a Linux or macOS machine with Docker, she saves the example `Dockerfile` with `linux-x64` replaced by `linux-arm64`:

```dockerfile
FROM debian:bookworm-slim
ARG CLAUDE_CODE_VERSION
RUN apt-get update && apt-get install -y --no-install-recommends ca-certificates curl \
 && rm -rf /var/lib/apt/lists/*
RUN curl -fsSL "https://downloads.claude.ai/claude-code-releases/${CLAUDE_CODE_VERSION:?set with --build-arg CLAUDE_CODE_VERSION}/linux-arm64/claude" \
      -o /usr/local/bin/claude && chmod 755 /usr/local/bin/claude
RUN useradd --uid 10001 --user-group --create-home --home-dir /var/lib/agent-proxy agent-proxy
ENV DISABLE_AUTOUPDATER=1
USER 10001:10001
ENTRYPOINT ["/usr/local/bin/claude", "self-hosted-agent-proxy", "run"]
```

The image downloads Claude Code, adds the `agent-proxy` user (UID 10001) with its own group, and launches the proxy's `run` command. The `ENV` line meets the requirement that auto-update be off. Turning it off in that user's settings file in the image would have been equally valid.

Next she builds from the `latest` channel, swapping `linux/amd64` for `linux/arm64`:

```bash
docker build --pull --no-cache --platform linux/arm64 \
  --build-arg CLAUDE_CODE_VERSION="$(curl -fsSL https://downloads.claude.ai/claude-code-releases/latest)" \
  -t <your-registry>/agent-proxy:latest .
```

After `docker push`, she copies the `sha256:` digest from the final line of output. The Deployment manifest, `agent-proxy-deployment.yaml`, refers to the image by that digest rather than by the tag:

```yaml
image: <your-registry>/agent-proxy@sha256:<digest>
```

In the same manifest she fills in `<pool-label>`, `<pool-name>`, and `<pool-taint-key>` with the label and taint of her node pool, which runs only the proxy.